**`SKILL.md` in a Claude Code plugin**

`SKILL.md` is the file that each Agent Skill in a Claude Code plugin's `skills/` directory needs. Every skill gets its own subdirectory under `skills/`, with `SKILL.md` inside it, as in `skills/my-skill/SKILL.md`. Claude invokes such a skill autonomously when relevant, and it can also be called directly with `/plugin-name:skill-name`. If a plugin's skill doesn't work in a Claude Agent SDK session, this layout is one of the things to verify.

```text
my-plugin/
└── skills/
    └── my-skill/
        └── SKILL.md
```